An 85% score for a Claude API ticket classifier means little until readers know how the labels are spread. If 80% of the cases share one label, always guessing that label earns 80%, and this majority-class baseline belongs in the report beside the model's number. Where positive and negative cases both appear, precision, recall and specificity are the better metrics than accuracy alone. Claude Platform's eval health checklist groups these practices for classification-style evals under its class balance check.